The check titled "Agentic tasks: symptom, not investigation" appears in the audit checklist of the eval-audit-and-sweep skill, part of Anthropic's "Picking the Right Model" workshop materials. It applies to eval tasks that ask an agent to diagnose or fix something, and it asks how much of the investigation the prompt hands over. A task description that already includes the log line, the failing test name or the relevant file measures whether the model can read a hint, not whether it can find one. The checklist prefers giving the agent only what a user would plausibly report and letting it fetch the rest.